A property management company is adding Claude to its tenant portal and must decide which features need more than a prompt. Tool use in the Claude API lets the application describe operations that Claude can request, and it fits whenever a task requires something the model can't do from text alone. Four kinds of task qualify, and the portal has one of each:

- **Actions with side effects:** emailing a plumber about a leak.
- **Fresh or external data:** fetching a tenant's current balance.
- **Structured, guaranteed-shape outputs:** producing a repair ticket as a JSON object with specific fields.
- **Calls into existing systems:** reaching the company's internal lease API.

For each, the developer defines a tool schema. Claude returns a `tool_use` block with arguments, the portal runs the operation, and the output goes back in a `tool_result` block.